# Rename, Reshape, Replace or Remove: Sorting Call-Site Changes in `anthropic` Python SDK 1.x

Many breaking edits between 0.x and 1.x of the `anthropic` Python SDK belong to one of four kinds, and the kind indicates how much judgment an edit needs.

**Renames** swap one identifier for another. `READ_MAX_BYTES` turns into `DEFAULT_MAX_FILE_BYTES`, `BetaBase64PDFBlockParam` into `BetaRequestDocumentBlockParam`, and `body=bytes` into `content=`. `Transport`, `AsyncTransport` and `ProxiesTypes` give way to the names in `httpx2`, the SDK's HTTP library.

**Reshapes** keep the value and change where it sits. A raw dict describing a structured-output format is nested under a new argument, on helper methods as on any other:

```python
# before: output_format={...}
# after:  output_config={"format": ...}
```

The exception is the helper form `output_format=Model`, which stays untouched.

**Replacements** hand a job to a different mechanism. Streaming through `parse(stream=)` becomes `messages.stream()`, `compaction_control` yields to server-side compaction, and `isinstance` tests on `Stream` need a new target. The text-completion interface, `completions.create` with `HUMAN_PROMPT` and `AI_PROMPT`, is rewritten for the Messages API. That rewrite requires picking a model, which is the project owner's call.

**Removals** normally end in a deleted argument. The sampling parameters `temperature`, `top_p` and `top_k` come out of SDK calls. One narrow path preserves them through `extra_body`, and it opens only when the upgraded code still sends API version `2023-06-01`, the call is pinned to an older model, and its dependence on the setting is visible in the code. If any condition fails, the parameter is deleted.